Omar is organizing a training session for every Claude user at his agency, plus a follow-up just for the legal office. His homemade mailing list is months old, and people have come and gone since he built it.

Claude for Government gives tenant administrators a current list. At the top of the Organizations page, Omar clicks **Copy user email addresses**. The page that opens lists email addresses for the whole tenant and for each organization, an organization being a workspace with its own users, seats, spend caps and settings. He takes the tenant-wide list for the training invitation and the legal office's list for the follow-up. Deactivated users are excluded from these lists, so anyone whose account has been deactivated will not be among the addresses he copies.